A retail analytics company is moving its C# assistant from the Claude API to Amazon Bedrock. Today, declined requests pass to a backup model through server-side refusal fallback, set with `Fallbacks` and the `server-side-fallback-2026-07-01` beta. The developer wonders whether those request settings carry over.

Both server-side forms, the `"default"` form (`new Default()`) and the array form that names models, are documented only for the Claude API and Claude Models on Google Cloud (Anthropic managed). On other platforms, the Anthropic C# SDK offers `BetaRefusalFallbackHandler` from the `Anthropic.Helpers` namespace, set in `Handlers` on that platform's client. The shape is shown here on `AnthropicClient`:

```csharp
new AnthropicClient {
    Handlers = [new BetaRefusalFallbackHandler { Fallbacks = [new("claude-opus-4-8")] }]
}
```

For Bedrock, the developer sets `Handlers` on the platform client instead, such as `AnthropicBedrockMantleClient` from `Anthropic.Bedrock`.